If token cost is no constraint and the job needs every bit of capability the model has, both Claude Sonnet 4.6 and Claude Sonnet 5 have a level for it, called `max`. When the job is instead one of the toughest coding or agentic assignments, Claude Sonnet 5 adds the option of `xhigh`. These names are effort levels, which govern token spending, and a Python Messages API request selects one with an argument such as `output_config={"effort": "max"}`.